Fresh files keep appearing in the Amazon S3 bucket, so a developer at an online music school concludes that the newly attached workspace for practice feedback is already writing there. A colleague points out that the school's lesson-booking workspace has used the same bucket for weeks.

The colleague's point matters. With customer-owned storage in Enterprise Frontier Safeguards (EFS, in beta), the usual way to confirm that an Admin API attach has taken effect is to watch for new objects under `slab/` or `safeguards-data/slab/` in the bucket. The bucket's `active` status doesn't show it, and reading the workspace back doesn't either.

When another workspace already sends data to that bucket, new objects don't show that this particular attach has taken effect. The school is in that position, so the developer asks the Anthropic account team before sending real traffic through the practice feedback workspace.